The business-pulse skill in Anthropic's small-business plugin includes a Gmail fallback, and it describes Gmail authentication as intermittently flaky. If the Gmail call errors, the skill tells Claude to skip the Watch List section silently and to write "Gmail unavailable" in the appendix. Claude is told not to surface an error in the middle of the pulse, the one-page business snapshot the skill produces.